At an IT services firm, a solutions architect is preparing to bid on work for a retail chain. He has two unknowns: which software the retailer runs, and which outside firms already handle parts of its operations. Draup for Sales, a plugin in the Claude marketplace built on Draup's proprietary data, covers both. Under technology, its listing says it shows the products an account uses and dated technology adoptions, so he can see when a technology was taken up. Under outsourcing and deals, it shows the service providers the account works with and for which workloads. Asking about the retailer gives him the installed products on one side and the providers, matched to the workloads they handle, on the other.